The clinical-trial-protocol skill, in the healthcare plugin of Anthropic's anthropics/healthcare GitHub repository, lists six things for Claude to extract from the published protocols it retrieves in the research step. They are the protocol structure, the endpoint definitions, the structure of the inclusion and exclusion criteria, the statistical analysis plans, the visit schedules and the safety monitoring. The protocols themselves come from the ClinicalTrials.gov MCP Server.